**Does automatic tunnel certificate renewal call Anthropic?**

No. On a Claude Platform MCP tunnel installed with the Anthropic Helm chart and programmatic access (Workload Identity Federation), renewal is a local operation with zero API calls. A new server certificate is signed using the CA that the Secret already holds, and the Kubernetes RBAC that ships with the chart covers everything the operation needs. The piece doing this work is the CronJob with the `-cert-renew` suffix, which runs `setup renew-cert`. The MCP tunnels feature is a research preview.